**Am I right that Westlaw and court e-filing are on the Claude for Legal wish list?**

Yes, both appear among the wanted connectors in CONNECTORS.md of Anthropic's anthropics/claude-for-legal repository. Thomson Reuters (CoCounsel, Practical Law, Westlaw) is wanted for research and drafting in every plugin. Court e-filing systems (PACER write, state e-filing) are wanted on one condition: a hard irreversibility gate. The same list asks for SS&C Intralinks / Datasite for VDR (virtual data room) access in `corporate-legal` diligence, Relativity / Everlaw beyond read access for the `litigation-legal` eDiscovery workflow, and state bar CLE trackers for `law-student` bar prep. Providers who build or operate one are directed to the repository's submission process.